"Did the agent get our answer or someone else's?" asks a developer at a translation agency, looking at one result event for a glossary lookup. She hoped to find two events, hers and another, and compare them.

Her session runs on Claude Managed Agents (beta, header `managed-agents-2026-04-01`) with async tools, which let the agent work on while tool calls run. A call there has at most one result event on the stream of the thread that made the call. Besides her client, the server can write `user.custom_tool_result` when it closes a call, and one of the agent's scripts can send it.

Timing settles only one case. If the custom tool call's result appears before her client sends its own, the result isn't hers. If it appears afterward, the call ID doesn't show who wrote it, so a matching ID doesn't confirm that the result came from her client.